Priya leads customer success at a logistics software company. Her team recorded dozens of customer calls last quarter, and product keeps asking what customers are saying most often. So far she has skimmed a few transcripts and passed along whichever quote she remembered.

Claude Cowork covers this with a workflow that Claude Academy publishes as the transcript theme extractor, a sales use case estimated at 10 minutes. Priya collects the call transcripts in one folder and points Cowork at it. Cowork reads them and clusters what customers said into themes, and each theme comes with a count and a quote. It then writes a one-page themes brief for product and marketing, so those teams receive a tally of what came up across the calls, backed by the customers' own words.